Main Content is a required part of an Anthropic Cookbook according to the cookbook-audit skill in the anthropics/claude-cookbooks repository. It is organized by logical steps or phases. Each one has a clear section header, explanatory text before code blocks saying what is about to be done, code examples, explanatory text after code blocks saying what was learned, and expected outputs where relevant. Understanding callouts on why an approach works, when to use it and its limitations are optional.